Claude for Government reaches an agency's members through the Claude apps. Each agency decides which apps to make available, and members work with Claude in those apps. Claude Desktop is one example. The Claude mobile apps are an exception, because Claude for Government isn't available in them. Administrators planning a rollout should therefore direct people to the apps that the agency has made available and leave the mobile apps out of the plan.